Suppose an import from another AI provider left out something you want Claude to remember, such as a personal detail unrelated to work. In the legacy memory experience, which remains in a small number of Team and Enterprise organizations, you can add it yourself as an edit. With the older Settings layout, go to **Settings > Capabilities** and click "View and manage memory". With the updated layout, open **Settings > Your Claude** and select "Manage" beside **Your memory**.